Keeping users inside Zoom while they authorize a Zoom App means avoiding the browser redirect of web OAuth. According to the `zoom-apps-sdk` skill in the partner-built Zoom plugin, that redirect is required only once, for the initial Marketplace install. Otherwise the app can call `authorize()` from the Zoom Apps SDK, a flow known as In-Client OAuth, which the skill rates better for UX. PKCE, the `code_verifier` plus `code_challenge` pair, should always be implemented, the skill adds.